The `resize` listener in the HD video resolution guide of the Zoom plugin for Claude matches video quality to the space available. On each resize it measures the container with `getBoundingClientRect()` and calls `stream.attachVideo`. It requests 1080p at 1920×1080 or larger, 720p at 1280×720 or larger, and 360p for anything smaller.

```javascript
window.addEventListener('resize', () => {
  const container = document.getElementById('zoom-container');
  const rect = container.getBoundingClientRect();
  
  // Adjust quality based on available space
  if (rect.width >= 1920 && rect.height >= 1080) {
    stream.attachVideo(userId, VideoQuality.Video_1080P);
  } else if (rect.width >= 1280 && rect.height >= 720) {
    stream.attachVideo(userId, VideoQuality.Video_720P);
  } else {
    stream.attachVideo(userId, VideoQuality.Video_360P);
  }
});
```